**Q: Our staff mostly want to drop spreadsheets and slide decks into a conversation and ask questions. Do we have to roll out Cowork for that? We're on Claude for Government.**

You don't. In Chat in Claude Desktop, Claude opens some attachment types, such as Excel and PowerPoint, by running code inside the sandbox, which is a dedicated local virtual machine on the user's device. This capability is called Advanced file analysis in Chat. Your agency does not need to make Cowork, the mode for longer tasks with a local workspace folder, available in order to get it.